No trigger happens at 2 AM on a spring-forward day, because that wall-clock time does not exist, and a time that a fall-back day contains twice produces two triggers. Both results follow from how scheduled deployments in Claude Managed Agents (beta) match cron against the literal local clock. The same rule holds `"0 20 * * *"` in `America/New_York` at 8:00 PM local through EST and EDT alike. Which clock counts is set by an IANA identifier like `"America/Los_Angeles"` in the schedule's `timezone`.